While estimating costs for a language-tutoring app, a developer notices that a teammate's config forces all model traffic to stay in the United States. He wants to know what that choice costs and what the alternative is.

The app calls Claude through Claude Platform on AWS, the Anthropic-operated offering billed via AWS Marketplace. It supports two inference geographies, which determine where the model runs. US keeps inference inside US data centers and carries a 1.1x pricing multiplier. Global lets inference route to any Anthropic-operated data center in the world and is charged at standard pricing.

The choice is made per request with the `inference_geo` parameter, for example `inference_geo="us"`, which works on Claude 4.6 and later models. If the app has no reason to stay in the US, using `global` avoids the multiplier.